**`--add-dir`, `/add-dir`, and `additionalDirectories` in Claude Code**

`--add-dir`, `/add-dir`, and `additionalDirectories` each give Claude access to directories beyond the one where Claude Code was started. They differ in when they apply. The `--add-dir <path>` CLI argument is passed at startup:

```bash
claude --add-dir <path>
```

The `/add-dir` command is typed during a session that is already running. The `additionalDirectories` setting goes in settings files and serves as persistent configuration.